**Which struct owns `Betas`?**

*There are three nested structs when you create a beta message batch with the Claude Go SDK: the batch, the request, and the request's params. I keep guessing which level the beta name belongs on.*

It belongs on the outermost one. `BetaMessageBatchNewParams`, the struct that describes the whole batch, carries the `Betas` field. The value is a `[]anthropic.AnthropicBeta` slice, given when you create the batch through `client.Beta.Messages.Batches`.

```go
params := anthropic.BetaMessageBatchNewParams{
    Betas:    []anthropic.AnthropicBeta{"output-300k-2026-03-24"},
    Requests: requests, // []anthropic.BetaMessageBatchNewParamsRequest
}
```

Betas are therefore named at the batch level. The one in this example, `output-300k-2026-03-24`, raises the `max_tokens` cap to 300,000 for batches on supported models, which do not include Claude Opus 5.6 or Claude Sonnet 5.6.